**When does an activity poll finish?**

A poll for recently active cloud sessions in the Claude Compliance API (Claude Enterprise only) keeps picking up fresh activity while you page, and it ends only on catching up with the present. The signal to stop is a `null` `next_page`. Until then, pass each token back as `page` and leave every other parameter unchanged. With cURL, the first request asks for sessions active since 08:00 UTC on December 3, 2026, using `order_by=updated_at`:

```bash
curl --fail-with-body -sS -G \
  "https://api.anthropic.com/v1/compliance/apps/sessions/remote" \
  -H "x-api-key: $ANTHROPIC_COMPLIANCE_ACCESS_KEY" \
  -H "anthropic-version: 2026-10-21" \
  --data-urlencode "order_by=updated_at" \
  --data-urlencode "updated_at.gte=2026-12-03T08:00:00Z" \
  --data-urlencode "limit=500"
```